For a monthly engineering report, Hana needs to know which agents her team created in March 2026. Her script currently downloads every agent and throws away those whose dates fall outside the month.

The List Agents endpoint (`GET /v1/agents`) in the Claude API's Managed Agents beta can do that filtering itself, through two optional date-time query parameters. `created_at[gte]` returns agents created at or after the given time, and `created_at[lte]` returns agents created at or before it. Both bounds are inclusive, so an agent created exactly at a boundary time appears in the results.

```bash
curl -g 'https://api.anthropic.com/v1/agents?created_at[gte]=2026-03-01T00:00:00Z&created_at[lte]=2026-03-31T23:59:59Z' \
    -H 'anthropic-version: 2026-10-21' \
    -H 'anthropic-beta: managed-agents-2026-04-01' \
    -H "Authorization: Bearer $ANTHROPIC_API_KEY"
```

The `-g` flag stops curl from interpreting the square brackets. Because each parameter is optional, Hana can also send just one bound.